**I assumed every Claude Desktop on third-party (3P) rollout needs an MDM profile. Is that still true with the Enterprise Admin Console?**

It isn't. A Claude Desktop on 3P deployment that uses the Enterprise Admin Console needs no MDM (mobile device management) profile. Users sign in with their work accounts, and the app downloads their settings from the organization's settings on claude.ai.

Don't conclude that a profile on the device has no effect, though. If one is installed, it can still decide some settings, and it can also keep that device off the console. So when a machine in a console deployment doesn't follow the settings you expect, check whether it carries a profile for Claude Desktop.